**Q: We'd want to host Greptile ourselves. Am I right that its caching savings would reach us too, not just Greptile?**

You are right, according to Anthropic's case study. After Greptile moved its AI code review to the Claude Agent SDK, its prompt cache hit rate, the share of prompt content served from cache, reached close to 90%. The case study reports that this reduced costs for Greptile itself and for customers who self-host. For customers running Greptile on their own Anthropic instances, it says the efficiency means AI code review can be rolled out at larger scale without costs rising in proportion.